**Connecting to Cloud SQL for SQL Server through a plugin**

For a connection to Cloud SQL for SQL Server, the Claude marketplace lists a plugin made for that purpose. Anyone browsing the plugins on claude.com will find it under the URL slug `cloud-sql-sqlserver`, marked as Anthropic verified. Connecting to that service is the job its description names. The plugin is called Cloud SQL SQL Server.